**`download_url` in the Zoom plugin's recording examples**

`download_url` is the field of a Zoom recording file object that the Recording Download Pipeline examples request when fetching the file. These examples, part of the partner-built Zoom plugin in anthropics/knowledge-work-plugins, use an axios GET with a bearer access token in the `Authorization` header and ask for the response as a stream:

```javascript
const response = await axios({
  method: 'GET',
  url: file.download_url,
  headers: { 'Authorization': `Bearer ${accessToken}` },
  responseType: 'stream'
});
```

The same file object also has the fields `file_type`, `file_extension` and `recording_start`.